**Worked Example: One Task in Kilo by Anaconda**

This illustration follows a developer through a task with Kilo by Anaconda, the AI coding agent powered by Claude, using the capabilities that its Claude marketplace listing describes.

Before the work starts, the developer's organization has set its model allowlists (which models are permitted), regions and team budgets, a step the listing says is done once. SSO (single sign-on), OIDC (OpenID Connect) and SCIM (System for Cross-domain Identity Management) come already set up. The developer picks an approved model and, by the listing's account, files no request to use it.

She explains the task to the agent in VS Code, then continues in the CLI and later in Kilo Desktop. JetBrains is the fourth supported option. The listing says her session and context follow her across these tools, so the first explanation does not need repeating.

Part of the task calls for running a notebook. The listing describes one app for writing code with an agent, running notebooks and managing conda environments, with 19,000 vetted packages accessible.

Her organization, which Anthropic bills directly, uses linked billing, a beta feature in which Anthropic bills for the Claude usage in Kilo. It may cover that usage with an existing Anthropic commitment or pay as it goes. Two limits apply: some credits can't be used, and any subscription charged by Kilo by Anaconda is billed separately.